How late can the date range run when computing Claude API per-token rates from reports? Say `GET /v1/organizations/analytics/cost` was last refreshed on Tuesday morning UTC and `GET /v1/organizations/analytics/usage` on Wednesday morning UTC. The older refresh sets the limit, and range ends belong on UTC midnights, so the latest valid end is the midnight that begins Tuesday. In the terms of the Usage and Cost Analytics API, `ending_at` may not pass the earlier of the two `data_refreshed_at` values. The start of the range should be a UTC midnight too.